**List Agents on Claude Platform on AWS**

On Claude Platform on AWS, List Agents (`GET /v1/agents`, Managed Agents beta) is served from the regional host `aws-external-anthropic.$AWS_REGION.api.aws`. The request is signed with AWS SigV4 from an access key ID and secret access key, sends the session token in `x-amz-security-token`, and names the workspace in the `anthropic-workspace-id` header.

```bash
curl https://aws-external-anthropic.$AWS_REGION.api.aws/v1/agents \
    -H 'anthropic-version: 2026-10-21' \
    -H 'anthropic-beta: managed-agents-2026-04-01' \
    --aws-sigv4 "aws:amz:$AWS_REGION:aws-external-anthropic" \
    --user "$AWS_ACCESS_KEY_ID:$AWS_SECRET_ACCESS_KEY" \
    -H "x-amz-security-token: $AWS_SESSION_TOKEN" \
    -H "anthropic-workspace-id: $ANTHROPIC_AWS_WORKSPACE_ID"
```